**Keeping diffs and confidence claims out of a model's typing**

To ensure that a model never re-types a byte of a diff or a confidence claim before the user sees it, the Claude Security plugin for Claude Code divides the fix job's work. Narrating and deciding belong to the model, while producing the output files belongs to a script. This rule is set out in the plugin's patch products specification, which describes itself as mirroring `report-spec.md`.